**Claude Desktop 20.12914.0 and console-managed allowed sites**

Claude Desktop 20.12914.0 changes how allowed sites and allowed egress hosts interact in Claude Desktop on third-party (3P). From that version on, Claude can open an organization's allowed sites in the built-in browser even if the allowed egress hosts leave them out. This matters to organizations managed from the Enterprise Admin Console that let Claude act only on the sites they allow. They should review those sites before their devices update to 20.12914.0 or later.